A full seat tier in Claude for Government has a particular effect on new people who come from the organization's directory. If such a person gets no seat and a full tier is the reason, they aren't added to the organization yet. One example is someone whose directory group is mapped to a tier with no free seat. This outcome differs from **Unassigned**, the status that applies to anyone else who has no seat.